**`ruleContent` and MCP tool allow rules in Claude Code**

`ruleContent` is the key that holds a rule's specifier in the `rules` array of a Claude Code permission update entry, such as one a `PermissionRequest` hook returns in `updatedPermissions`. For an MCP tool, an allow rule matches only when `ruleContent` is omitted. The rule `mcp__github__get_issue` is therefore written with the tool name alone:

```json
{ "toolName": "mcp__github__get_issue" }
```